**`plugins.update` for rollback and promotion (Python)**

In the Python SDK, `client.organization.plugins.update` calls `POST /v1/organizations/plugins/{plugin_id}` of the Claude Enterprise Plugins API with the `write:plugins` scope. Give it an earlier version of an organization-owned plugin to roll back, or a newer stored but unserved build to promote it. Members get the change before the response returns, and no version is created. The call also pins the plugin, and neither the API nor claude.ai can unpin it.

```python
client = anthropic.Anthropic()

plugin = client.organization.plugins.update(
    "plugin_01Hq3vX8kZcN2mB7pR4tY9wL",
    served_version_id="pluginver_01Jd5sK2nQ8wE4rT6yU1iO3p",
)
```